Deshawn writes one Python service that runs on his laptop during development and on Cloud Run in production. To call Claude through Google Cloud, he has drafted an if-else block that loads different Google credentials depending on where the code finds itself.

Application Default Credentials (ADC) replace that block, and they are the recommended way to authenticate the `AnthropicGoogleCloud` client in the Anthropic Python SDK. When neither `token_provider` nor `credentials` is passed, the client discovers credentials through `google.auth.default()`. ADC covers `gcloud auth application-default login`, the `GOOGLE_APPLICATION_CREDENTIALS` variable, workload identity on GKE and Cloud Run, and the GCE and Cloud Functions metadata server.

Deshawn runs the `gcloud` login on his laptop and relies on workload identity on Cloud Run. The credentials load lazily on the first request, not at construction, and stay cached for the life of the client.